Searching the Terraform Registry for a resource that starts a conversation with her agent, the developer of a garden planning app comes up empty. The Anthropic Terraform provider (beta; breaking changes are expected) doesn't create Claude Managed Agents sessions. A session is started by the application, or by a deployment on its schedule.

Terraform's job is to define the agent and environment and hand over their IDs. With an `anthropic_beta_agent` named `assistant` and an `anthropic_beta_environment` named `dev`, the configuration adds:

```hcl
output "agent_id" { value = anthropic_beta_agent.assistant.id }
output "environment_id" { value = anthropic_beta_environment.dev.id }
```

The garden app's backend takes those two values and starts a session when a user asks for a planting plan. For a recurring job such as a Monday frost digest, an `anthropic_beta_deployment` resource would start the sessions on a schedule instead.